**Update Google-Managed Project Data Controls**

Update Google-Managed Project Data Controls is an endpoint in the Claude API beta reference. It edits the data controls of a Google Cloud project used with Claude on Google Cloud's Agent Platform, where those controls cover encryption keys and storage buckets.

```
POST /v1/organizations/providers/google/projects/{project_number}/data_controls
```

A request can switch a control on, switch it off, or change which key or bucket is set for a region. The update is partial: any control or region that the request does not include keeps its current state.